After a colleague pasted in three slides from another file, Elena's travel agency presentation ended up with mismatched lettering. She wants to restore one consistent pair of typefaces and needs to know which ones the deck's theme calls for. The deck uses Sunset Boulevard, from the theme-factory skill in Anthropic's anthropics/skills GitHub repository. Its typography entry names two fonts: headers are set in DejaVu Serif Bold, and body text is set in DejaVu Sans. The fix is therefore mechanical. Elena changes each slide title to DejaVu Serif Bold and each paragraph or bullet to DejaVu Sans. The bold weight is part of the header specification, while the body font is listed simply as DejaVu Sans. Both names appear in `skills/theme-factory/themes/sunset-boulevard.md` if she wants to check them.